**Code review: a proposed CLAUDE.md for Claude Code**

The pull request adds this file, which Claude Code will load into every session:

```markdown
# Project
- Tests use vitest
- Typecheck: pnpm tsc --noEmit
- IMPORTANT: never edit the generated client in src/gen/
- I like short replies
```

**"Tests use vitest": remove.** Ask whether Claude could find this by reading the code, and whether it would actually look. Both answers are yes. Every line costs some attention on every task, relevant or not, and the recommendation is to stay under 200 lines. The exact command for one test file is more useful: `pnpm vitest run path/to/file.test.ts`.

**Typecheck line: keep, but know its limit.** It tells Claude the command so Claude can verify its work as it goes. Having Claude Code run the typecheck itself, and return Claude to work when it fails, takes a `Stop` hook.

**IMPORTANT line: move.** If Claude keeps missing a line, emphasis probably won't cure it. Either the line is buried in an overlong file or it is a rule with no exceptions. This one allows none, so make it a hook, which Claude Code applies rather than leaving to Claude's judgment.

**"I like short replies": move.** Personal preferences belong in `CLAUDE.local.md`, which you list in `.gitignore`.

**Missing content.** Add the lint command, misleading spots in the code, team decisions the repo doesn't record, and anything corrected twice already:

```markdown
- Use the error helpers in src/lib/errors.ts, never throw raw strings
- src/legacy/ is still live but don't copy its patterns into new code
```